The director of a small charity wonders whether AI belongs in her team's internal work or in the service the public touches. Adalat AI, a legal-tech nonprofit in India, uses Claude for both, through two different products. Claude Code serves the inside of the organization, where it accelerates engineering. The Claude API serves the outside, where it powers a national WhatsApp helpline that puts court case information directly into the hands of litigants, the people who are parties to a case. Anthropic's case study describes the split as Claude Code for engineering speed and Claude's API for accessible justice. The case study reports 50–200% productivity gains from the first and multilingual legal information across the country from the second.